A helper function that builds Claude API request parameters for live traffic may not work unchanged for batch jobs. If it turns on `stream`, sets `speed`, supplies `fallbacks` or sends `max_tokens: 0`, its output isn't allowed in an asynchronous batch. Leave out the first three and give `max_tokens` a value other than zero before the request goes to the Message Batches API, the Claude API feature that runs Messages API requests asynchronously at half price.